**Stage by stage: roles compared with measurements in an AI-native SDLC**

Anthropic's December 17, 2026 article "The path to an AI-native SDLC: where and how to start" describes who does what at each stage of the software development lifecycle (SDLC), and also how to time each stage when looking for a bottleneck. The two views can be read side by side.

**Plan.** Claude drafts the intent (what to build) and a person accepts it. The clock runs from request created to requirements approved, using the tracker.

**Design.** Claude writes the spec and a person signs it off. Timing starts at requirements approved and stops at spec approved, with the tracker or design docs as evidence.

**Build and test.** Claude plans, writes code, runs tests and fixes failures, while a person approves the plan and checks the results. One interval covers both stages, from ready to build to pull request (PR) ready for review, taken from the tracker and PR history.

**Deploy.** Claude reviews every PR, and a person approves the PR and release. Three intervals apply. CI history gives the time from CI triggered to final result, including queue time and reruns. PR history gives the time from PR ready for review to required approvals complete. PR history and deployment logs give the time from PR merged to live in production.

**Maintain.** Claude diagnoses incidents and a person decides what to fix, with production issues feeding back into planning. The incident tracker and deployment logs show the time from problem detected to fix live in production.